**A code offered on one site and missing on another**

Lucía, an events planner, notices that Claude offered her a login code for a venue booking site but offered none when she reached her Google sign-in page. She wonders whether something broke.

This is expected in Claude Desktop on third-party (3P), version 20.10192.0 or later, once an admin has let Claude find sign-in codes. When Claude finds a one-time code in a connected app such as email, the secure sign-in form names where Claude found it. Lucía selects **Fill in** to use the code, or **Type it instead**. A found code is part of the conversation and goes to the inference provider.

Claude offers no code in these places:

* The sites of banks and payment services that Claude Desktop recognizes
* The sign-in pages of Google, Apple, Microsoft, Okta, Auth0, and GitHub
* Scheduled runs